**Why a recent date fails, and why skill numbers shift**

A skill usage request for a very recent day can come back as an error that states the latest day available, and a number fetched for a given day can differ by a few percent when fetched again some days later. Both are expected behavior of the Claude API's Get Skill Usage endpoint (`GET /v1/organizations/analytics/skills`, Claude Enterprise plan, `read:analytics` scope). Its data typically trails by one day, with the delay depending on the query, and remains subject to revision in the days that follow.